**Q: We're budgeting a coding agent and have shortlisted only the smaller Claude models. Is it worth testing a bigger one with effort turned down?**

Yes, put a stronger model at lower effort on the shortlist. Every token price of Claude Opus 5.5, cache reads included, is twice that of Claude Sonnet 5.5. Cost per solved task tells a different story. On Anthropic's SWE-bench Pro subset, whose scores are not comparable to the public leaderboard:

- Opus 5.5 at `low`: 87.4% solved, $0.12 USD per solved task
- Sonnet 5.5 at `high`, its default: 87.6% solved, $0.11 USD per solved task

The solve rates match within run-to-run noise, and Opus 5.5 cost only about 7% more per solved task. Price both configurations on your own traffic before deciding.